**Server-side fallback with Resumable Messages**

Server-side fallback is the fallback option to use, where it is available, for a Claude API request that enables Resumable Messages (beta header `resumption-2026-10-08`). The alternative, the Claude SDK's fallback middleware, returns an error for such a request. Server-side fallback has one limit when the SDK resumes turns automatically: only the first request of a turn can fall back on the server.